**Refusal handling and tracing on Anthropic-managed Claude on Google Cloud: supported?**

Yes to both. Claude Models on Google Cloud (Anthropic managed) is the Claude API run by Anthropic and reached through your Google Cloud project. For refusals, it supports classifier refusals and streaming refusals. The three fallback features tied to classifier refusals are beta: client-side fallback, server-side fallback and fallback credit.

For observability, OpenTelemetry is supported, with both API tracing and SDK tracing. SDK middleware is available too. Neither is marked beta.

Enterprise Frontier Safeguards is offered in beta, as are Enterprise Frontier Safeguards for customer traffic and the Safety Cases API. Supported models appear under **Availability** on each feature's page.